**Q: On Google Cloud with the Anthropic managed option, how is the URL for updating a telemetry destination put together? Does my project ID go in it?**

Yes, the Google Cloud project is part of the URL. For the beta Update a Telemetry Destination operation on Google Cloud (Anthropic managed), the address is:

```
https://claude.googleapis.com/v1/projects/$ANTHROPIC_GOOGLE_CLOUD_PROJECT/locations/global/claudeOrganization/invoke/v1/organizations/telemetry_destinations/$DESTINATION_ID
```

Read it in two halves. The first half starts at `claude.googleapis.com`, names your project in `/v1/projects/$ANTHROPIC_GOOGLE_CLOUD_PROJECT`, and ends with `/locations/global/claudeOrganization/invoke`. The second half is the normal Claude API path, `/v1/organizations/telemetry_destinations/$DESTINATION_ID`, appended unchanged. That is why `/v1/` appears twice.

The location segment is `global`. `$DESTINATION_ID` is the `tdst_...` ID of the destination, the OTLP/HTTP endpoint that receives your OpenTelemetry spans. The method is POST.